**I'm new to this. I just hooked Linear up to Claude on my laptop. How do I get Claude to use it in a chat, and will it be on my phone too?**

Click the "+" button in the lower left of the chat, or type "/" to open the same menu. Hover over "Connectors" and toggle on the services you want Claude to use for that conversation. Claude can then use them whenever they're relevant to what you ask. With Linear on, a request such as "Create a new issue for the login bug" leads Claude to create the issue in your Linear workspace.

As for the phone, a service you connected on Claude or Claude Desktop becomes available the next time you log in to your account on Claude for iOS or Android.